**The shape of `routes`: `map[string]string`**

`routes` sends each subdomain or full hostname to one upstream URL in the proxy of MCP tunnels on Claude Platform (research preview). Its type is `map[string]string`, a flat map and not a list. Every value has the exact form `scheme://host:port`, and the port cannot be omitted. A value that includes a path is refused when the configuration loads, with `invalid upstream (must be scheme://host:port)`.

```yaml
routes:
  wiki: http://10.0.1.20:3000
  tickets: http://10.0.1.21:9000
```

Bare keys like these also need `tunnel_domain` set.